Google Play subscribers who upgrade to the Claude Ultra plan are charged the full price of the new plan at the time of the upgrade. The unused value of the previous plan is converted into extra days on the new plan. As a result, the renewal date lands a few days later than a full month.